A QA lead has thought of one more thing to check in the generated slide decks and needs to know where the code for it belongs. Three similar-looking paths in the project make the choice unclear.

In the Eval-Driven Agent Development workshop (GitHub repository anthropics/cwc-workshops), each path has its own role. `src/eval-runner.ts` is the eval runner, and it should not be modified during the workshop. `src/graders.ts` is where the graders, the checks that score output, are kept, and new ones are added there. `src/graders/...` contains solution graders.

His new check goes in `src/graders.ts`. The workshop's CLAUDE.md gives Claude the same default and tells it not to import the solution graders unless asked. It adds that such a request may come at some point, to import the predefined graders "so we're all on the same base."